**Covering risks particular to one nonprofit**

Some concerns are specific to an organization: how volunteers use AI tools, how images of minors are handled, or how AI-generated content figures in advocacy work. A first draft of an AI policy is a starting base, and the people who run the nonprofit understand these risks. Claude Academy's recommended approach is iteration, which means reading the draft and then asking Claude to expand or strengthen the particular sections involved.